**Maximum value length for `/regex/` patterns in Claude Code plugin eval `expect:`**

Every `/regex/` pattern in `expect:`, the input guard of a mocked MCP tool in `claude plugin eval` (Claude Code v2.1.269 or later), checks values only up to a maximum length. A value longer than that counts as a violation, which aborts the run with score 0. The limit depends on the pattern: quantifiers can lower it, and a leading `^` raises it. Patterns should therefore start with `^` and use few quantifiers.

```yaml
expect:
  branch: "/^feature-[a-z]+$/"
```